**Worked example: reviewing a Zoom Team Chat integration that fails to post**

Suppose a developer has written a small integration that should post "Hello from my integration" to a Zoom channel, and the message does not appear. A reviewer compares the work with "Send Your First Message", an example in the team-chat skill of the Zoom plugin. That plugin is a partner-built Claude plugin for planning, building and debugging Zoom integrations, found in the anthropics/knowledge-work-plugins repository on GitHub.

*Is it the right API?* The example applies to the Zoom Team Chat API, where the sender of a message is the authenticated user. The developer wants the post to come from the authenticated user, so the example fits.

*Do the method and address match?* According to the skill, the request is `POST https://api.zoom.us/v2/chat/users/me/messages`. The reviewer reads the developer's URL piece by piece: the host `api.zoom.us`, then `/v2/chat/users/me/messages`.

*Is the body complete?* The skill's minimal payload needs the text in `message` and a channel ID in `to_channel`, and nothing more:

```json
{
  "message": "Hello from my integration",
  "to_channel": "CHANNEL_ID"
}
```

*Can this user reach the channel?* A well-formed body is not enough, because the skill warns that `to_channel` must point to a channel the user can access. The reviewer asks the developer to confirm this for the account that authenticated.

*Is the scope correct?* The skill's other warning concerns scopes, and the one it gives for sending a message is `chat_message:write`. The reviewer ends by checking that the integration uses it.